**Mocking the continuation of a fetch-plus-client-tool turn**

*I'm writing test fixtures. After I send my `tool_result`, what does the Claude API return if `web_fetch` was deferred?*

When Claude called `web_fetch` directly, not through programmatic tool calling, the fetch result comes first. Claude's new text and a fresh `stop_reason` follow:

```json
{
  "stop_reason": "end_turn",
  "content": [
    {
      "type": "web_fetch_tool_result",
      "tool_use_id": "srvtoolu_01HxbWnMRmbWyMfUtJKC45rA",
      "content": {
        "type": "web_fetch_result",
        "url": "https://example.com/article",
        "content": {
          "type": "document",
          "source": {
            "type": "text",
            "media_type": "text/plain",
            "data": "Full text content of the article..."
          }
        }
      }
    },
    {
      "type": "text",
      "text": "The article argues that... and your machine is running Linux..."
    }
  ]
}
```

Note the nesting for your fixture: the result block wraps a `web_fetch_result`, which carries the `url` and a `document`, here plain text with the page body in `data`. `end_turn` is one possible stop reason, not the only one.